**Worked example: Claude Desktop on shared training-room Macs**

A company on the Claude Enterprise plan has a training room whose Macs are used by different employees each day. Some of the machines are older Intel models and the rest run on Apple Silicon. Staff want both Claude Desktop and Cowork. The company manages its Macs with Jamf, an MDM (mobile device management) solution. The same approach is open to administrators on the Team plan.

*Mixed hardware.* The administrator wonders whether two packages are needed and finds that one is enough. The Universal build of Claude Desktop for macOS works on Intel and Apple Silicon machines alike and supports all Mac hardware.

*Cowork.* No second item goes on the deployment list. Cowork is installed automatically as part of downloading and installing Claude Desktop for macOS.

*Delivery.* The administrator uploads the PKG, the macOS installer package, to Jamf and deploys it to the training-room Macs as the target machines. With Kandji or Microsoft Intune the procedure would have the same two parts, uploading the PKG and then deploying it.

*Updates.* Because these are shared machines, the administrator follows the guidance for that case: disable auto-updates via enterprise policies and manage updates centrally through the MDM. New versions of Claude Desktop then reach the room through Jamf, and the person who happens to be sitting at a Mac is not responsible for updating it.

The finished plan consists of one Universal PKG, one Jamf deployment and one policy that turns auto-updates off.